`cache_control` is the Messages API field that enables Claude prompt caching, the reuse of a previously processed prompt prefix. Where the field sits decides the mode. Placed once at the top level of the request body, it gives automatic caching, and the system picks the last cacheable block as the cache breakpoint. Placed on individual content blocks, it creates explicit cache breakpoints that the developer positions. All active Claude models support both modes. One platform limit applies: automatic caching is not offered on Amazon Bedrock (`bedrock-runtime`).